**My last progress update had all the output. Is the call done?**

*Async tools, Claude Messages API. The final lines went out while the status was still "running", and then the process exited. Skip the closing result?*

Don't skip it. The call's latest `tool_result` still says `"running"`, so Claude might wait for a result that never arrives. Even when a running result already carried the last output, end the call with a final result that has short `content`:

```json
{
  "type": "tool_result",
  "tool_use_id": "toolu_01",
  "content": "Job 12 has finished."
}
```

A final result doesn't need a `status`, which is why this one has none. The output you already sent needn't be repeated. Once the final result is in, send nothing more for that call.